A publisher converts its backlist into ebooks with an agent that works through hundreds of chapters in one turn. Some runs halt for going on too long, and the developer wants to label the cause and know whether the chapter conversions in progress survive.

Claude Managed Agents (beta) names the two limits in its errors:

| Limit | Error |
| --- | --- |
| Tool use limit | `tool_use_limit_reached_error` |
| Compaction limit | `compaction_limit_reached_error` |

In a session with async tools, the agent starts scripts that make the tool calls. On the primary thread, either limit stops the turn without blocking those scripts: new calls can still run, and the developer's next message leaves the scripts open. The conversions can keep going, and an interrupt is what ends them. A subagent's thread differs, because there the next message can end scripts.